**Worked example: preparing for a meeting with the Manatal plugin for Claude**

Manatal's listing in the Claude marketplace says that having recruiting data within reach helps users move faster on decisions that matter, and it names candidate shortlisting, meeting preparation and pipeline reviews. This illustrative example takes meeting preparation and matches each step to the plugin's tools by name.

A recruiter has a conversation scheduled with an applicant and wants the background first.

1. **Read the record.** The tool `get_candidate` is named for retrieving a candidate. Schooling, work history and labels have their own tools: `list_candidate_educations`, `list_candidate_experiences` and `list_candidate_tags`.
2. **Check earlier remarks.** Notes about the applicant come under `list_candidate_notes`. For notes on the role or on a contact, the plugin offers `list_job_notes` and `list_contact_notes`.
3. **Fill gaps.** If the applicant mentions a degree or a past role that is missing, `add_candidate_education` and `add_candidate_experience` are the matching tools. An applicant who is not yet in Manatal calls for `create_candidate`.
4. **Record the outcome.** After the meeting, `add_candidate_note` suits an impression of the person. Remarks that belong elsewhere go to `add_job_note`, `add_contact_note` or `add_organization_note`.
5. **Link the person to a role.** When the recruiter decides to proceed, `add_candidate_to_job` is the tool named for attaching the candidate to an opening.

The order above is one possible sequence and is not prescribed by Manatal. The claim of faster decisions is the listing's own.